**Our marketplace-level header command in Claude Code runs without any per-install approval, while plugin entries prompt us. Why the difference?**

It comes down to where the command is declared. A `headersHelper` prints HTTP headers as JSON for downloads. On a marketplace `url` source, you declare it in a settings file, for example in an `extraKnownMarketplaces` entry, and not in the catalog that the marketplace publishes. Claude Code therefore doesn't ask the user to accept it on each install or update.

The settings file that declares the command decides when it runs. User settings, a `--settings` file, or a managed settings file on the machine run it without asking. Project settings require workspace trust for that folder. Server-managed settings require approval of the delivered settings in interactive sessions where Claude Code asks for it.